**Checklist: singular and plural names in Zoom scopes**

Several Zoom granular scopes (the OAuth strings listed for individual API endpoints) differ from their neighbours by a single letter or a `list_` prefix. The checks below follow the granular scopes reference in the partner-built Zoom plugin for Claude, found in anthropics/knowledge-work-plugins.

**Zoom Tasks collaborators**
- Adding is plural: `tasks:write:collaborators`.
- Removing is singular: `tasks:delete:collaborator`.
- Getting a task's collaborators carries a prefix: `tasks:read:list_collaborators`.
- All three also exist with an `:admin` suffix.

**Zoom Tasks comments**
- Adding and deleting are singular: `tasks:write:comment` and `tasks:delete:comment`.
- Reading is plural and has no prefix: `tasks:read:comments`.
- An `:admin` version is listed for each.

**Team Chat channel members (Chat Channels table)**
- Inviting members is plural, `team_chat:write:members`, and has an `:admin` variant.
- Joining a channel is singular, `team_chat:write:member`, and has none.
- One singular scope, `team_chat:delete:member`, covers both removing a member and leaving a channel.
- Batch removal is `team_chat:delete:batch_members`, and listing members is `team_chat:read:list_members`.
- The delete and list scopes each come with an `:admin` variant.

**Team Chat group-based endpoints**
- "Invite channel members (Groups)" is plural: `team_chat:write:groups:admin`.
- "Remove a member (group)" is singular: `team_chat:delete:group:admin`.
- "List channel members (Groups)" is `team_chat:read:list_groups:admin`.
- These three are listed only in their `:admin` form, so the reference shows no plain version of them.